Dana manages contracts at a furniture manufacturer. She has no law degree, but the company keeps an outside attorney she can call. While setting up the ai-governance-legal plugin from Anthropic's claude-for-legal repository, she needs to describe herself correctly.

The plugin's cold-start interview asks, "Who'll be using this plugin day to day?" and offers three answers:

1. **Lawyer or legal professional**: an attorney, a paralegal, or legal ops working under attorney oversight.
2. **Non-lawyer with attorney access**: a founder, business lead, contracts manager, or someone in HR or procurement who has an in-house or outside attorney to consult.
3. **Non-lawyer without regular attorney access**: someone handling this themselves.

Dana fits option 2. The answer matters because it feeds the work-product header on every output and, for non-lawyers, frames outputs as research for attorney review.